A junior developer has been told to add a shipping price feature to a Wix app. She understands the business rule but cannot tell which kind of Wix component it belongs in, and she worries about building the wrong thing.

The Wix plugin for Claude includes an orchestrator skill, a coordinating skill that makes this choice for her. It does three things. First, it automatically determines the right extension type for the use case. Second, it spawns implementation sub-agents, helper agents that carry out the work. Third, it validates the result.

She can therefore describe the feature in terms of what it should do and leave the selection of extension type to the orchestrator. It activates automatically when she asks Claude to build a feature for her Wix CLI app.